An access token with the `org:admin` scope is one of the credentials accepted for managing organization webhook endpoints, the URLs that receive events about your organization in a Claude API beta. It has a catch: if the token is scoped to a workspace other than the organization's default workspace, it can't make any endpoint management request. The other accepted credentials are an Admin API key, which can make all of those requests, and a personal or service account key scoped to the organization.